**Q: I'm picking a thinking setup for a new Claude API project in Java. Do I have to decide up front how much the model should think?**

No, not if you use a Claude 4.6 or later model. The recommended mode there is adaptive thinking, in which Claude decides dynamically when to think and how much thinking a request deserves. You don't supply a token count for it.

The recommendation covers Fable 5, 5.1 and 5.2, Mythos 5, 5.1 and 5.2, Opus 4.6 and later, and Sonnet 4.6 and later. In the Java SDK, the type that requests this mode is `ThinkingConfigAdaptive`, passed to `.thinking(...)` on the `MessageCreateParams` builder. Choosing a fixed thinking budget yourself is the approach for models older than 4.6.